**MCP servers as search providers for Claude Code**

An MCP server is an external server that adds custom tools to Claude Code, and it is the way to use a different search provider. The built-in WebSearch tool runs its queries against Anthropic's web search backend. To search through another provider, add an MCP server that exposes a search tool.